**Anatomy of the command that saves an MCP tunnel connect token on Docker Compose**

An install of a Claude Enterprise MCP tunnel that must move to the correct tunnel needs credentials in two parts. The first is a connect token from that tunnel, which is skipped when the install's token already appears on the tunnel's page. The second is that tunnel's trust in the install's certificate authority (CA), and those steps depend on whether you supplied the CA or server certificate or the setup component created the CA. The command below handles the first part on Docker Compose. Ask an Owner for the token and run the command from the deployment directory.

```bash
(
  sudo -v && printf 'Connect token: ' && read -rs TOKEN; echo
  [ -n "$TOKEN" ] && printf %s "$TOKEN" |
    sudo install -m 0400 -o 65532 -g 65532 /dev/stdin data/connect-token &&
    sudo ls -l data/connect-token
)
```

- The parentheses run everything in a subshell.
- `read -rs TOKEN` takes the pasted token silently after the prompt.
- `[ -n "$TOKEN" ]` stops an empty entry from being stored.
- `printf %s "$TOKEN"` pipes the value to `install`, which reads `/dev/stdin` and writes `data/connect-token` with mode `0400`, owner `65532` and group `65532`.
- `ls -l` supplies the proof: the listing shows the current time and a size above zero.

The Helm commands for connect tokens and setup tokens use the same subshell, silent read, emptiness test and pipe, with `kubectl` reading `/dev/stdin` in place of `install`.

Timing differs by host. An added host, meaning a host other than the first, doesn't store a new connect token at this stage. It waits until a later step of the correction calls for it.